srt-proxy, the HTTP proxy that Anthropic's Sandbox Runtime runs standalone, closes the client connection after a refusal it generates itself, once the response is written. That response nevertheless carries `Connection: keep-alive`. A client should therefore not reuse a connection after a response with `X-Deny-Reason`, the header naming the refusal. The connection may stay open after some refusals, such as `tunnel_required` and those from a parent proxy, the upstream proxy set with `--parent-proxy`.